**Q: We let a developer bill either of two teams through Claude apps gateway. Does she get a separate spend limit for each team?**

No. In Claude apps gateway's own spend limits, she has one total and one cap per period, regardless of which team's model id a session uses. Spend on `platform-claude-opus-4-8` and on `data-claude-opus-4-8` counts toward the same total. By default her cap is the lowest of her groups' caps. The per-team split shows up in AWS billing, which groups Bedrock spend by the cost allocation tag on each application inference profile. If the lowest cap is too tight, set a per-user cap for her.